**Tool tokens switching columns between the first and second call**

An agent with `get_weather` and `get_time` tools logs usage for two Claude Messages API calls a minute apart. In call one, the combined size of both definitions shows up as `cache_creation_input_tokens`. In call two, which falls inside the cache lifetime, that amount appears as `cache_read_input_tokens`. The shift from written to read is the signature of prompt caching for tool definitions, enabled by putting `"cache_control": {"type": "ephemeral"}` on the last tool in `tools`.